**Google Cloud's Agent Platform as the inference provider**

Google Cloud's Agent Platform has two recommended credential kinds in the Enterprise Admin Console for Claude Desktop 3P, chosen on the **Connection** page.

- With Google accounts, use **Interactive sign-in** and enter a **Google OAuth client ID** and **Google OAuth client secret** from your own Desktop-app OAuth client.
- With another identity provider, use **Workforce Identity** and fill in **Workforce Identity audience** and **Workforce Identity IdP (OIDC)**.